**Reusing the AWS credentials that developers already have**

Priya leads a backend team whose engineers use the AWS CLI every day, and she doesn't want to hand out a shared key for Claude. Her company has a workspace on Claude Platform on AWS, which is the Claude API operated by Anthropic and billed through an AWS account.

The AWS profile method of Claude Desktop on 3P fits. It needs Claude Desktop 19.9903.0 or later, and outbound web identity federation turned on for the AWS account. Priya prepares a named profile on each device and gives the profile's role the permissions that AWS sign-in uses, with her own workspace ARN:

```json
{
  "Version": "2012-10-17",
  "Statement": [
    {
      "Effect": "Allow",
      "Action": [
        "aws-external-anthropic:CreateInference",
        "aws-external-anthropic:CountTokens"
      ],
      "Resource": "arn:aws:aws-external-anthropic:us-west-2:123456789012:workspace/wrkspc_01AbCdEf23GhIj"
    },
    {
      "Effect": "Allow",
      "Action": "sts:TagGetWebIdentityToken",
      "Resource": "*"
    },
    {
      "Effect": "Allow",
      "Action": "sts:GetWebIdentityToken",
      "Resource": "*",
      "Condition": {
        "ForAnyValue:StringEquals": {
          "sts:IdentityTokenAudience": [
            "https://api.anthropic.com",
            "https://platform.claude.com"
          ]
        },
        "StringEquals": {
          "aws:CalledViaLast": "aws-external-anthropic.amazonaws.com"
        }
      }
    }
  ]
}
```

She then opens **Developer > Configure Third-Party Inference…**. In the **Connection** section she sets **Inference provider** to **Claude Platform on AWS** and **Credential kind** to **Cloud vendor profile**.